**I denied a folder in the Enterprise Admin Console, yet sandboxed commands in Claude Code can still read it. What am I missing?**

Two things in the computer's managed settings can cause this while a developer is signed in. The first is `sandbox.filesystem.allowRead`. That list persists, and sandboxed commands can read the paths in it even when your console settings deny them.

The second applies on Linux. If the computer has an `Edit` allow rule, sandboxed commands can also read that rule's folder when your console's `sandbox.filesystem.denyRead` names the folder or a folder that contains it. Check the computer's settings for both cases when a denied path stays readable.